The product manager of a collaboration app is sketching a feature that lets users delegate tasks to AI without leaving the app. She wants an example of a company that has done this for both engineers and non-engineers.

Anthropic's September 28, 2026 post names Notion as one. Notion uses Claude Managed Agents, Anthropic's suite of composable APIs for building and deploying agents at scale, to let teams hand work to Claude inside their workspace.

The uses differ by role. Engineers use it to ship code, and other employees use it to produce websites and presentations. Dozens of tasks can run in parallel while the team works on the results together. For her sketch, the relevant details are that the handoff happens inside the workspace and that many tasks proceed at once.